**Keys that keep or clear a fullscreen selection**

An active selection in the normal prompt view of Claude Code's fullscreen rendering (research preview) survives some keys. `Esc` keeps it highlighted while doing its usual job, such as interrupting the running response or dismissing an open dialog. `PgUp`, `PgDn`, `Ctrl+Home`, and `Ctrl+End` keep it, as does an arrow, `Home`, or `End` key pressed with `Shift`, `Alt` or `Option`, or `Cmd`, `Win`, or `Super`. Any other key clears it, including plain arrow keys, `Enter`, and typed characters. A key bound to `selection:clear` always clears it.